Whether an application acts for individual people decides which Zoom OAuth method it should use, according to the Authentication Guide in the Zoom plugin for Claude. An application that performs actions on behalf of individual users belongs with User OAuth 2.0. When the code is a backend service and no user interaction is needed, the guide's recommendation is Server-to-Server OAuth.